An administrator at a community college looks after three web servers. Two of them run PHP 8.2, and the third, which hosts the course catalog, is still on PHP 8.0. A developer wants the catalog to use Claude for writing short course summaries and asks whether the server is ready.

The developer plans to use the Anthropic SDK for PHP, the `anthropic-ai/sdk` library that lets PHP applications access the Claude API. Its requirement is PHP 8.1.0 or later. The two PHP 8.2 servers meet it, but the catalog server on 8.0 does not, so the administrator has to upgrade that machine to at least 8.1.0 first. Once the upgrade is done, the developer installs the SDK:

```sh
composer require "anthropic-ai/sdk:^1.25.0"
```

The project also needs a PSR-18 HTTP client, for which Guzzle can be added.